**Publishing diligence results as an artifact**

An artifact in Claude Cowork gives the deal team one link to the document index and material-issues list from data room diligence. It addresses the fact that a diligence summary is stale the moment the seller uploads another folder. Ask Claude:

```
Publish the document index and material-issues list as an artifact for the deal team. Re-run it against the connected data room and keep a short "what's new since the last run" note at the top.
```